To bring the apps people use outside of work into their conversations with Claude, Anthropic widened the set of services that can be connected to the Claude apps. Work tools were already supported, and the change on April 23, 2026 added everyday-life apps alongside them, including AllTrails, Instacart, Audible, Tripadvisor and Intuit TurboTax. Anthropic calls these links connectors, and it described the expansion in a post titled "New connectors in Claude for everyday life."